# How to move traffic to a new range on the IP allowlist

These steps use the Python SDK and the Claude Admin API's beta IP allowlist endpoints. The SDK sends the `admin-ip-allowlist-2026-10-22` beta header for you.

**Before starting**, read the list and, if the allowlist is on, look at `enforcement.admin_access.type` in the response. It tells you where admins or owners can open the settings page if a write goes wrong. `listed_addresses_only` limits them to listed addresses. `any_address` allows any address if the page is available to your organization, and you should test it from an unlisted address first.

1. Add the new range and keep the old one:

```python
import anthropic

client = anthropic.Anthropic()
current = client.beta.organization.ip_allowlist.retrieve()

client.beta.organization.ip_allowlist.update(
    ip_ranges=[*current.ip_ranges, "2001:db8::/48"],
    ip_ranges_version=current.ip_ranges_version,
)
```

2. Wait about 15 minutes, then confirm that the apps and traffic being moved work from the new range. A successful call to the allowlist endpoints isn't proof, since they follow a change within seconds.
3. Move the traffic.
4. Remove the old range, sending the request from an address that stays listed.

If the allowlist is on and step 4's list no longer covers your address, the API returns 400 with `ip_allowlist_would_lock_out` in `error.details.error_code`. Next to it in `error.details` is `current_ip`, the address to cover. An empty list gets 400 `ip_allowlist_cannot_remove_last_range`; keep a range, or turn off the allowlist in settings first.

**Afterward**, check the Compliance API's Activity Feed if you have set it up. It records each added and removed range, and a Claude Console organization has no record of who made changes without it. If the system that reads the feed was on the old range, step 4 can block it, so alert on a 403 there.